**The two option structs of a webhook-woken Go worker**

A self-hosted environment in Claude Managed Agents executes tools on your own infrastructure, and a webhook can wake its worker on demand. The Go SDK supplies no `RunOne` helper that claims and runs an item in one call. Claiming and servicing are separate steps, each configured by its own struct in the `environments` package.

The first struct shapes the poller, which claims items from the queue:

```go
poller := environments.NewWorkPoller(ctx, client, environments.WorkPollerOptions{
    EnvironmentID:      environmentID,
    EnvironmentKey:     environmentKey,
    BlockMs:            param.Null[int64](),
    ReclaimOlderThanMs: param.NewOpt[int64](2000),
    Drain:              true,
    AutoStop:           param.NewOpt(false),
})
```

A null `BlockMs` makes polling non-blocking, and `Drain: true` ends it when the queue runs dry. `AutoStop` is false because the item handler force-stops each item.

The second struct is filled in once for every item that `poller.Next()` delivers:

```go
worker.HandleItem(ctx, environments.HandleItemOptions{
    WorkID:         item.ID,
    EnvironmentID:  item.EnvironmentID,
    SessionID:      item.Data.ID,
    EnvironmentKey: environmentKey,
    WorkSecret:     item.Secret,
})
```

Four of the five values come from the claimed item, and only the environment key comes from the program's own configuration. Note that the session ID sits one level down, at `item.Data.ID`. `WorkSecret` is the per-session credential that allows the worker to mount memory stores. Set it on every call, since omitting it makes any session with memory stores fail at claim time. It should never be logged.

Both snippets run in a goroutine off `context.Background()`, launched by the webhook handler, because the session run outlives the delivery timeout. The program stays alive until that goroutine returns.